**Turning a point from Claude into a position on my screenshot**

*Hi all! Claude (standard-tier model) says a button is at (728, 273) in my 1920×1080 screenshot. Can I click there directly?*

Not yet. Claude reports pixel positions in the image it processed, and on the standard resolution tier your screenshot was resized to 1456×819. The origin `(0, 0)` is the top-left corner, x increases to the right, and y increases downward. Rescale the point to your original dimensions in Python:

```python
x, y = 728, 273
orig_x = x * 1920 / 1456  # 960.0
orig_y = y * 1080 / 819   # 360.0
```

You can skip the conversion in two cases: when the image needed no resize, or when you resized it yourself to 1456×819 before sending it and work with that copy.